`google-business-profile` is a skill in the Windsor.ai for Web Analytics plugin for Claude that works with Google Business Profile through Windsor.ai. According to the plugin's listing, it covers location views, clicks, calls, direction requests and search keywords. It also covers reviews and ratings, local posts and photos, and confirmed changes such as publishing or updating.